**Q: As far as I know, an API key is the only credential the Claude API accepts from Go code. Has that changed?**

An API key isn't the only choice. Workload Identity Federation is also among the authentication options for reaching the Claude API with the Anthropic Go SDK, which requires Go 1.25 or later.

The API key route remains available and is the one the basic client setup uses. By default the client looks up the `ANTHROPIC_API_KEY` environment variable, and `option.WithAPIKey` supplies a key directly:

```go
client := anthropic.NewClient(
	option.WithAPIKey("my-anthropic-api-key"),
)
```

If you stay with a key and it is a personal or service account key scoped to the organization, send the workspace ID in the `anthropic-workspace-id` request header.